**Q: With Zoom RTMS individual video, I get one person's camera at a time, and picking someone new replaces the old feed. Correct?**

Correct. The RTMS connection reference in the partner-built Zoom Plugin for Claude says RTMS supports subscribing to one participant camera stream at a time, and the newest successful subscription replaces the previous participant stream. The flow runs as follows:

1. Open a video media socket with `data_opt = VIDEO_SINGLE_INDIVIDUAL_STREAM`.
2. Subscribe to the `PARTICIPANT_VIDEO_ON` and `PARTICIPANT_VIDEO_OFF` events.
3. When an event arrives, pick the `user_id` you want.
4. Send `VIDEO_SUBSCRIPTION_REQ` on the signaling socket.
5. Wait for `VIDEO_SUBSCRIPTION_RESP`.

The subscription request goes over the signaling socket, not over the video media socket opened in step 1.